A bakery owner near Oakland has been turned down by two banks and wants to know whether any lender exists for businesses like hers. One kind that does is a community development financial institution, or CDFI, and Pacific Community Ventures (PCV) is an example based in the Bay Area. PCV is a mission-driven lender. It backs small business owners whom traditional banks have overlooked, and its stated purpose in doing so is to create good jobs. Although PCV is based in the Bay Area, its research and data work reaches nationally. Anthropic featured the organization in a customer conversation in June 2026 because PCV uses Claude across that lending, research and data work.